Turning a plain-English description of an ideal customer into a ranked list of decision makers, complete with emails and phone numbers, is the job of one skill in the Apollo plugin for Claude Code and Cowork. That description is called an ICP, or ideal customer profile, and the skill covers the whole path from ICP to enriched leads. It is named prospect and is invoked as `/apollo:prospect`. The Apollo plugin is partner-built and lives in the anthropics/knowledge-work-plugins repository on GitHub.